"Unchanged since commitment" and "complete and correct" are separate claims about Access Transparency events on Claude Platform. Cryptographic verification supports the first alone. An access might lack a record, or a record might describe the access inaccurately, and the proofs would not address either case. The feature providing those proofs, the beta transparency log read through the Compliance API, also leaves Access Transparency's coverage and its event arrival times as they were.